**The plugin scored worse than the baseline, but CI stayed green**

*One of my Claude Code plugin eval cases has a negative delta against the no-plugin baseline. I expected `claude plugin eval` to fail the build for that. Why didn't it?*

The delta is informational. `claude plugin eval` reports the with-plugin score minus the without-plugin score, shown as `Δ`, but that figure never changes the exit code. Scoring affects the exit code through `--threshold`: a case whose with-plugin score falls below it makes the command exit 1. A case can therefore trail the baseline and still pass.

Problems writing or publishing the HTML report don't change the exit code either, so a 0 is no proof that the report was written or published.